**My script updates one Claude Tag field at a time over HTTP and nothing else ever changes. Porting it to Terraform should behave identically, yes?**

It won't. The Claude Tag API (beta, Claude Enterprise organizations only) treats an omitted setting in a direct request as "leave it alone". The Anthropic Terraform provider treats omission as "clear it" for five settings of a channel or workspace resource: `enabled`, `instructions`, `model`, `environment_id` and `guest_policy`. After that apply, the stored value can't be brought back.

One channel setting behaves as your script expects. The channel's reply mode, `reply_mode`, holds its current value when the Terraform configuration doesn't mention it. When you port the script, write out each of the five settings that you want to survive, including those the script never touched.